**Before my sync script edits group membership in Claude Enterprise, how can it tell which groups it's allowed to touch?**

Check each group's `source_type`. A value of `"direct"` marks a group your enterprise created itself, either in claude.ai organization settings or through the Admin API, and such groups work with every group endpoint. A value of `"scim"` marks a group provisioned by your identity provider. Those are readable only: renaming one, deleting it or changing who belongs to it returns 400, since the identity provider owns it. In Python:

```python
client = anthropic.Anthropic()

for group in client.beta.organization.rbac_groups.list(limit=20):
    if group.source_type == "direct":
        print(f"editable: {group.name}")
```